Owen leads a mobile team and is trying to rebuild an Anthropic-hosted environment that a former teammate deleted. He hopes that the organization's activity history lists the libraries it installed and the settings it passed in.

The Compliance API feed at `GET /v1/compliance/activities` gives him counts only. In the `anthropic_cloud` config on activities such as `environment_deleted`, `num_environment_variables` is the number of environment variables set. `num_packages` is the number of distinct package specs to install, counted across every package manager. Variable names, variable values and package specs are never recorded.

```json
{"type": "anthropic_cloud", "networking_type": "limited",
 "num_environment_variables": 4, "num_packages": 12}
```

Owen has to recover the real names and values from his team's own notes. The counts still serve as a check: a rebuild with nine packages is three short. Either count may be absent on activities recorded before the field was introduced.